Omar wants to give his data-pipeline agent twenty reusable workflows plus project conventions, and he fears that all of it will crowd the agent's working memory. He has been pasting only one workflow at a time into the prompt.

The Claude Agent SDK (Python and TypeScript) loads these pieces into the context window, the information available to Claude during a session, in different ways. The system prompt appears in every request as a small fixed cost. CLAUDE.md files load at session start via `settingSources`, and their content is in every request, although prompt-cached. Skills are lighter: at session start, setting sources load only their descriptions, which are short summaries, and a skill's full content loads only when it is invoked.

Omar makes the twenty workflows skills and keeps the conventions that always apply in CLAUDE.md.